**Our retry wrapper for the Claude Tag API sorts failures by HTTP status. Which statuses should it expect when we add, update or delete a Bundle's credentials?**

Credential error codes in the Claude Tag API (beta, for Claude Enterprise organizations only) use three statuses. Two codes use `409`: `credential_already_exists` and `credential_host_in_use`. One uses `503`: `create_outcome_unknown`, which means that the API couldn't confirm that it added the credential. Every other credential error code, such as `credential_auth_required` or `credential_read_only`, uses `400`. Because one status can have several causes, branch on `error.details.error_code` when the response holds it. In Python:

```python
CREDENTIAL_STATUS = {
    "credential_already_exists": 409,
    "credential_host_in_use": 409,
    "create_outcome_unknown": 503,
}  # every other credential error code has status 400

code = body["error"].get("details", {}).get("error_code")
```